`express.json({ verify })` is where an Express app that receives Zoom webhooks should capture the raw request body, according to "Meeting + Webhooks + OAuth Refresh Orchestration", a guide in the partner-built Zoom plugin for Claude (anthropics/knowledge-work-plugins). The guide says to use that raw body for signature verification. Its `verifyZoomSignature` function reads `rawBody` from the request, builds the signed message from it and the timestamp header, and compares an HMAC-SHA256 digest with the signature header:

```ts
const ts = String(req.headers['x-zm-request-timestamp'] || '');
const sig = String(req.headers['x-zm-signature'] || '');
const rawBody = (req as any).rawBody || JSON.stringify(req.body);
const msg = `v0:${ts}:${rawBody}`;
const expected = `v0=${crypto.createHmac('sha256', secret).update(msg).digest('hex')}`;
return sig === expected;
```